**Does `token_endpoint_auth` on a Claude vault credential show my OAuth client secret? I only see a `type` in there and wonder whether the secret was dropped.**

A lone `type` is the expected output. For an `mcp_oauth` vault credential in the Claude API's Managed Agents beta, the returned `refresh.token_endpoint_auth` object names only the method used to authenticate to the token endpoint, which is the URL that refreshes the access token. It has three possible values:

- `"none"`: the token endpoint requires no client authentication.
- `"client_secret_basic"`: HTTP Basic authentication with client credentials.
- `"client_secret_post"`: POST body authentication with client credentials.

The last two methods take a `client_secret` when you create the credential, but responses never include it, because sensitive fields aren't returned.